A contractor has replayed captured sessions from a bike-shop repair assistant on Claude Fable 5.1 and wants to attach the evidence to a team ticket without pasting in anyone's chat.

The right attachment is the `--json` output of `drop_block_probe.py`, the probe that replays captures against the Claude API to test preserved thinking, the check that drops or rejects a `thinking` block when the conversation before it has changed. That output lists request ids, statuses, entries, headers, digests, token counts and file names. Message content is not in it. One step comes first: the contractor should search the output for part of the API key or token used for the run, and share it only after that search. The capture files themselves hold the full conversations and do not belong on the ticket.